**Automatic delegation to subagents in Claude Code**

Automatic delegation is how Claude, in Claude Code, hands a task to a subagent without being told to. A subagent is a specialized assistant that works in its own context window. Claude bases the choice on three inputs: the task description in your request, the `description` field in each subagent's configuration, and the current context. You can encourage Claude to delegate proactively by putting a phrase like "use proactively" in the subagent's `description` field.